With no parameters, the Claude Enterprise Admin API call `GET /v1/organizations/spend_limits/effective` covers all members, 20 rows at a time. Any page size from 1 to 1000 can be chosen with `limit`, and later pages are fetched by passing the previous `next_page` value as `page`. Results can also be restricted to as many as 100 specific members by their `user_...` IDs. If fewer rows return than IDs were sent, note that non-members are dropped from `data` without an error. That filter is `user_ids[]`. Enterprise-plan organizations with usage credits enabled can use this public beta API.